A price-comparison agent reads dozens of shop pages a day and keeps notes between runs. One week it starts favoring a single seller, and the developer finds a strange instruction in the saved notes that appears to have come from a web page.

This is a known risk with memory stores in Claude Managed Agents (beta), the document collections that carry information across sessions. Stores attach with `read_write` access by default. When the agent handles untrusted input, such as user-supplied prompts, fetched web content or third-party tool output, a successful prompt injection (text that hijacks the agent's instructions) could write malicious content into the store. Later sessions then read that content as trusted memory, so the damage outlasts the session that was attacked.

The developer can correct the bad memory through the API and set `access` to `read_only` on stores the agent need not modify.